Two co-founders of a board-game rules assistant disagree about their Claude API bill. One wants Claude to think less and run on a smaller model right away; the other fears wrong rulings at the table.

Sorting the options into two kinds settles the sequence. Free wins lower spend and leave output quality alone: prompt caching, input-token hygiene (including a prompt audit), loop hygiene, output-token hygiene and batch processing. Tradeoffs exchange intelligence for savings: budgets, effort, model choice and multi-model architectures.

The founders work the free wins first, starting with caching, which then stays on. Batch processing adds latency, so it suits only traffic that no player is waiting on. The first founder's ideas are both tradeoffs and come last, because each changes what the model can do, and overshooting costs quality. A cheaper model that fails a ruling still bills its tokens, and the retry bills again.